"Audit your repetitive tasks" is Part I of the "Mapping automation opportunities" exercise in Claude Academy's course AI Fluency for Small Businesses. It asks the learner to think about the past week of work and list 5–10 tasks that felt repetitive or time-consuming. Suggested examples are responding to customer inquiries, updating social media, generating invoices, following up with leads and compiling reports.